**Questions and answers about Claude Code on the web**

*Does Claude Code on the web take the place of a developer's current Claude Code setup?*

Anthropic describes the web interface, now called cloud sessions, as something that complements an existing Claude Code workflow. It adds a way of running tasks in the cloud.

*What work does Anthropic recommend running in the cloud?*

It singles out three kinds as especially effective. The first is answering questions about how a project works and how its repositories are mapped. The second is bugfixes along with routine, well-defined tasks. The third is backend changes, because Claude Code can verify those through test-driven development, where tests are used to check the code.

*Did the launch include a mobile option?*

Yes. As part of the research preview announced on October 20, 2025, Anthropic made Claude Code available in its iOS app so developers could explore coding with Claude on the go. The company was explicit that this was an early preview, and it expressed the hope of quickly refining the mobile experience based on user feedback.

*Where does a task actually run?*

Each one runs in a sandbox, an isolated environment that carries both network and filesystem restrictions.

*How is repository access limited?*

Git interactions go through a secure proxy service, an intermediary that handles those operations. Anthropic says the proxy ensures Claude can access authorized repositories only, which helps protect a user's code and credentials across the whole workflow.